**What the test `error` message leaves out**

The `error` field of a failed Claude API telemetry destination test gives a reason such as `TLS failure` or `HTTP error (status 403)`, and four kinds of content are always absent from it: the destination's response body, any header value, a network address, and TLS details. An HTTP status code can appear, when the destination returned one, but the body that came with that status does not.